**Anthropic Java SDK 2.64.0**

Released on 2026-09-18, version 2.64.0 of the Anthropic Java SDK added the method `compactBeforeNextTurn()` to the tool runner. The client gained `BetaRunnableTool` and began rejecting tool classes and output classes that cannot be instantiated. Rate limits gained `group` with `display_name`, and the release deprecated the `group_type` field.